**Review comments on a response handler moving from Claude Sonnet 5.5 to Claude Opus 5.6**

This Python function handles replies for a freight-quote service. The service uses structured outputs (JSON that follows a schema) and strict tool use (tool inputs that follow a schema). It receives the stop reason and content blocks as plain values.

```python
def handle(stop_reason, blocks):
    for b in blocks:
        if b["type"] == "tool_use":
            origin, dest, weight = b["input"].values()
            get_quote(origin, dest, weight)
    texts = [b["text"] for b in blocks if b["type"] == "text"]
    return json.loads(texts[0])
```

**Comment 1: `stop_reason` is never read.** Claude Opus 5.6 can stop with `schema_enforcement_failed`, which Claude Sonnet 5.5 doesn't return. Neither do Claude Sonnet 5 or Claude Opus 5.5, 5, 4.8, 4.7, 4.6, 4.5 and 4.1. Upgrade to the latest SDK version, then branch on the stop reason before touching content. Run tools only at `tool_use`, and use JSON only at `end_turn`.

**Comment 2: add a mismatch branch.** That new stop reason means that the response missed the schema. Discard it and retry, with a cap on attempts. If we deploy on Amazon Bedrock, the same rare event arrives as an error instead.

**Comment 3: positional unpacking is unsafe.** On Claude Opus 5.6, every field of a strict tool's input can arrive in any order, and so can optional fields in general. A swapped origin and destination would produce the wrong quote. Write `b["input"]["origin"]` and so on.

**Comment 4: `texts[0]` should be `texts[-1]`.** An earlier `text` block can contain unfinished JSON, so the output comes from the last one. If we later switch to `client.messages.parse()`, wrap it in error handling, because it can raise a JSON error in Python and in TypeScript.